A food bank's warehouse tool depends on a laptop that must stay awake so a timer script can launch the weekly shelf-count agent. Whenever someone closes the lid, the count is skipped.

A deployment in Claude Managed Agents (beta) moves the timer onto the platform. It needs an `agent`, in the same shapes that CreateSession accepts, and an `environment_id`; both are required. `initial_events` carries the opening instruction, and `schedule` has `type: "cron"`, an `expression` and a `timezone`.

```json
{
  "name": "Weekly shelf count",
  "agent": "agent_abc123",
  "environment_id": "env_abc123",
  "initial_events": [
    { "type": "user.message", "content": [{ "type": "text", "text": "Run the weekly shelf count." }] }
  ],
  "schedule": {
    "type": "cron",
    "expression": "0 20 * * 5",
    "timezone": "America/New_York"
  }
}
```

This schedule fires Fridays at 20:00 New York time. The Python and TypeScript method is `client.beta.deployments.create`.